**New bucket name field for Amazon S3 (EFS, beta)**

**New bucket name** is where you type the name that you'll give the Amazon S3 bucket for Enterprise Frontier Safeguards (EFS) customer-owned storage, a beta feature that keeps a workspace's Sealed Safety Data in your own cloud account. The field belongs to the Claude Console's **Connect storage** dialog and appears after you select **Amazon S3** as the provider and click **Continue**. Alongside it, you enter the AWS account ID and the AWS region where the bucket will be created. The name of a bucket that you already own must not be reused here.